A cron job at a radio-station playlist service signs in to HashiCorp Vault the company's preferred way and pastes the result where a self-hosted Claude Managed Agents server might read it. The developer wants to replace this workaround with something supported.

The choice of login method in the server's `secret_store` section depends on the setup. With Docker Compose, on a host, or with the server Helm chart, use `approle`, where the server logs in with a role ID and a secret ID read from a file.

The company's method is neither `approle` nor `kubernetes`, so `token_file` fits. It is meant for any other Vault login method. Run Vault Agent beside the server, have it write its token to a file, and name that file:

```yaml
secret_store:
  type: hashicorp_vault
  address: https://vault.internal:8200
  prefix: cma-server/prod/
  token_file: /run/vault/token
```

Set exactly one login method, so remove any `approle` or `kubernetes` block.